**What the allowlist in Organization settings > Connectors does and does not grant**

An Owner of a Claude Enterprise organization with the HIPAA configuration can approve certain tool integrations one by one through an allowlist in Organization settings > Connectors. Approval makes an integration usable but gives it no coverage under Anthropic's Business Associate Agreement (BAA), which the HIPAA configuration extends to local Claude Code and Cowork sessions. Protected health information (PHI) therefore cannot be used with them. The list is the Desktop extension allowlist, and it controls desktop extensions, which stay off until added.